A support bot with an order-lookup tool and a system prompt describing its role needs its long chat condensed. The developer keeps both the prompt and the tool definition on the summary request, unchanged from the rest of the chat. No order gets looked up as a result, because the summarizing step only reads definitions and does not run tools. Matching the setup in this way is the guidance for on-demand compaction, the Claude API beta behind the header `compact-2026-09-04`.